**A finished job that nobody collects**

Elise built an invoice-reconciliation server with a dedicated endpoint for fetching final output and a push message announcing completion. Claude Code never calls the endpoint, and Claude never receives the reconciled totals.

Her server speaks the Model Context Protocol (MCP) and answers long calls with tasks, but she placed the outcome in methods that Claude Code skips. Claude Code does not use `tasks/result`, `tasks/list` or `notifications/tasks`. It learns about a task by polling `tasks/get`, so the outcome has to be in those responses.

For a finished reconciliation, the `tasks/get` response carries `"resultType": "complete"`, sets `status` to `completed`, and holds the normal `tools/call` result in a top-level `result` object. For a failed one, it sets `status` to `failed` and includes a top-level `error` object `{ code, message, data }`.